**The acceptance check in a measured latency search**

The acceptance check prices every configuration other than the baseline (the current setup) in a measured latency search, an eval-based comparison of speed changes on the Claude API. A configuration is one combination of model, effort and thinking setting. The check sends about twenty requests spread over the task types and reads only three things: whether the API accepts them, the tokens used and the seconds taken. The plan states whether dollars or minutes is the binding limit, and is re-priced from each stage's actual cost.